**`RBACGroups.Delete` in the Anthropic Go SDK (beta)**

`client.Beta.Organization.RBACGroups.Delete` deletes an organization's RBAC (role-based access control) group. The Anthropic Go SDK defines this beta method with two arguments, a `context.Context` and an `rbacGroupID` string. It sends DELETE /v1/organizations/rbac_groups/{rbac_group_id} and returns `(*anthropic.BetaDeletedRBACGroup, error)`, whereas `New`, `Get` and `Update` on the same service return `*anthropic.BetaRBACGroup`.

```go
res, err := client.Beta.Organization.RBACGroups.Delete(ctx, rbacGroupID)
// res: *anthropic.BetaDeletedRBACGroup
```